Summaries of field reports arrive fine in a beekeeping log app, both one at a time and in bulk. The new feature, which sets up an agent to investigate hive problems, is refused the moment it tries to create anything.

The app's role has `AnthropicInferenceAccess`, the narrowest managed IAM policy on Claude Platform on AWS that is sufficient to run inference. It covers synchronous and batch calls and includes the `Get*` and `List*` read wildcards, so the role can even view existing agents. It grants no Claude Managed Agents write action, though: nothing that creates, updates, archives, deletes, processes or rotates.

Attaching `AnthropicLimitedAccess` in its place fixes this. That policy holds all `AnthropicInferenceAccess` actions and adds every Managed Agents action, so one role can run inference and manage agents. Services that only send model requests can stay on `AnthropicInferenceAccess`.